**Q: I'm not a lawyer. What happens if I use the privacy-legal PIA skill and want to file our impact assessment with a regulator?**

Before a DPIA or equivalent assessment goes to a regulator, the claude-for-legal pia-generation skill has Claude read `## Who's using this` in the plugin's config CLAUDE.md. If the role is Non-lawyer, Claude asks whether you have reviewed it with an attorney and must not proceed without an explicit yes.

If you haven't, it generates a 1-page brief for the attorney: regime and regulator, why the submission is being made (mandatory trigger or voluntary), risks identified, residual risk, flagged uncertainty, and three things to ask before filing. To find counsel, it points to your professional regulator's referral service, such as a US state bar or the SRA/Bar Standards Board in England & Wales.